**We want Enterprise Frontier Safeguards data to live in Google Cloud Storage. Is the setup the same list of resources as for S3?**

It's close, with one addition. For customer-owned storage on Google Cloud Storage, Enterprise Frontier Safeguards (EFS, in beta) has you create four things in your own cloud account: the bucket, an encryption key, custom roles, and grants to Anthropic's accounts. The key encrypts the bucket. The grants are what give Anthropic access. On Amazon S3, by comparison, you create a bucket, a key, and roles, and the roles themselves give Anthropic access to the bucket.